Imagine a polling job that maps each closed Safety Case to one of three outcomes and raises an error on anything else. That job stops working once Anthropic introduces a fourth close reason, which it can do in the beta Safety Cases API (Compliance API). A default branch for unknown values avoids the failure. The same tolerance is needed for new fields and for unfamiliar values in `policy_categories`, `enforcement_action` types, the `kind.type` of a Safety Notice (Anthropic's message to you), and `status.reason.type`.